**Should I optimize my prompt before or after picking the Claude model?**

*I'm cutting the cost of a Claude API app and I have an eval. My instinct is to polish the prompt first, then shop for a model. Is that the right order?*

Reverse it. In an eval-driven cost search for a Claude-powered app, you first choose the model by walking the grid of models and effort settings, then freeze that choice. Prompt hillclimbing, meaning repeated prompt edits scored against your eval, comes after that. A climb run before the model is frozen is wasted, because prompt gains do not transfer across models. A lighter mechanical audit of the prompt does happen before the grid walk, but the iterative climb waits until the model is fixed.